**Q: Our live artifacts in Claude Desktop prompt for approval every single time they call an MCP tool, and the team is getting tired of clicking. As the admin of a third-party deployment, what are my options?**

Look at `mcpPersistentAlwaysAllowEnabled` first. Claude Desktop v7.37095.0 (2026-11-24) changed live artifacts in third-party (3P) deployments to ask for approval at each MCP tool call when that key is `false`.

One exception lets you keep the key at `false`, and it has two parts that must both hold. Your organization provides the server, through `managedMcpServers` or an organization plugin, and you set the tool to `allow`. Providing the server without setting the tool to `allow` still leaves the prompt at each call.